The `slack_channel_id` query parameter takes Slack's own channel ID, which starts with `C` or `G`, and narrows the Claude Tag API's list-channels request to a lookup of one channel. That request doesn't page: the cursor and any valid `limit` are ignored, and no cursor is returned. The API is in beta for Claude Enterprise organizations only. In Python:

```python
client = anthropic.Anthropic()

channels = client.beta.organization.claude_tag.slack_channels.list(
    slack_workspace_id="T01ABCD2EFG",
    slack_channel_id="C01ABCD2EFG",
)
```